The AWS CLI can stand in for the KMS console when you create a customer-managed encryption key (CMEK) for Claude Platform on AWS. Save your key policy as `key-policy.json`, replace `<REGION>` with the key's region, and run:

```bash
aws kms create-key \
  --region <REGION> \
  --description "Anthropic CMEK" \
  --key-usage ENCRYPT_DECRYPT \
  --policy file://key-policy.json
```

The output includes `KeyMetadata.Arn`, the ARN of the new key. Copy it for whoever adds the key in Claude.